**Managing an organization's external key configs through the Claude API**

An organization that works with external key configs in the Claude API has six operations available. It can create a config, list the ones it has, get one by ID, update one, delete one, and validate one against the customer's KMS (key management service). All six apply to the caller's own organization and share one base path:

```
/v1/organizations/external_keys
```

The Claude API reference documents them among its beta organization endpoints under the name External Keys.